Tomás runs a plugin marketplace for a company whose developers clone the same monorepo into different places, such as home folders and scratch drives. He wants Claude Code to suggest the payments plugin to anyone working in `services/payments`, and he has started listing each person's full path.

That list isn't needed. The `cwd` signal in a plugin's `relevance.signals` block in `marketplace.json` holds glob patterns for the session's working directory. Claude Code compares each pattern with the absolute path and, if the session is inside a git repository, also with the path relative to the repository root. One repository-relative pattern covers every clone:

```json
"relevance": {
  "signals": {
    "cwd": ["services/payments"]
  }
}
```

The comparison normalizes separators to forward slashes and ignores case, so backslashes or different capitalization don't break it. Outside a git repository, only the absolute path is tested.